**Keeping issue tracking in the terminal**

Staying in the terminal while tracker records keep pace with development work is the purpose behind one Claude Code integration. From the terminal, a user can open a new issue, manage existing ones, look after projects, move an item to a different status, or search across workspaces in Linear. The tool that provides these actions inside Claude Code is the Linear plugin.